A developer building a recipe-planning app in PHP needs to send Claude a request field for which the SDK method has no named argument. She considers dropping the SDK and assembling the HTTP request by hand.

The Anthropic PHP SDK can send undocumented or extra parameters to any endpoint. `Anthropic\RequestOptions` has three options for this: `extraQueryParams` for the query string, `extraBodyParams` for the body, and `extraHeaders` for headers. They go in `requestOptions` on the call:

```php
use Anthropic\RequestOptions;

$message = $client->messages->create(
    maxTokens: 1024,
    messages: [['role' => 'user', 'content' => 'Hello, Claude']],
    model: 'claude-opus-5-6',
    requestOptions: RequestOptions::with(
        extraQueryParams: ['my_query_parameter' => 'value'],
        extraBodyParams: ['my_body_parameter' => 'value'],
        extraHeaders: ['my-header' => 'value'],
    ),
);
```

Keys in these arrays use the API's own spelling. Although the PHP named argument is `maxTokens`, the matching key in an extra array is written `max_tokens`.